**The subject check on a Claude Tag identity token**

The subject check ties an identity token, the JWT that Claude Tag presents through Federated agent access, to your organization. In its strongest form, `sub` must be one of the full subjects of your own agents. The minimum form requires `sub` to start with your organization's **Subject prefix**, or `tenant` to equal your organization ID; this accepts every agent in the organization. JWT and OIDC libraries don't run this check for you. It is necessary because one issuer serves every Claude Tag organization.